**Q: If I delete my saved API key in Claude Science, the key is dead, right?**

No. Removing the key in Claude doesn't cancel it at the site that issued it. A removed key stays valid at that site until you revoke it there, so revoking is a separate step that you take with the site itself.

To remove a key that you saved for a Claude Science plugin's site, go to **Settings > Capabilities > Credentials**. That's also where you replace a key with a different one. If your aim is for the old key to stop working entirely, remove it in **Credentials** and revoke it at the site as well.